**Is Claude Fable 5 still the newest Fable model? I'm starting a project and a colleague gave me the ID `claude-fable-5`.**

No, a newer one exists. The ID your colleague passed along is the Claude API model ID for Claude Fable 5, which Anthropic released on June 9, 2026 and now classes as a legacy model. You can still use it, because the legacy label hasn't removed it from availability. The current model in the Fable line is Claude Fable 5.2, and Anthropic suggests that anyone on Claude Fable 5 consider migrating to it. For a project that's only starting, look at Claude Fable 5.2 first. Anthropic also publishes a migration guide that lays out what changes between the two.